Which text should go into the archive? A museum audio-guide studio drafts exhibit scripts with Claude Managed Agents. Editors watch words appear on screen as they are generated, and a junior developer proposes saving those on-screen fragments as the final script.

The fragments come from event deltas, a beta feature (header `managed-agents-2026-04-01`) that previews response text during generation. Previews are a best-effort display aid. The authoritative record is always the buffered `agent.message` event, which is emitted after the model request that produced it completes.

So the editor screen may render previews, but the archive should store the `content` of the buffered `agent.message`. The code that saves scripts can skip `event_start` and `event_delta` events entirely: a client that ignores previews still receives a complete, correct stream.